**Delete versus redact in memory stores**

`client.beta.memory_stores.memories.delete()` in the Python SDK removes a memory from a Claude Managed Agents memory store (beta) but leaves its versions, the immutable `memver_...` snapshots. Versions belong to the store and not to the individual memory, so the audit trail extends to deleted memories. Scrubbing sensitive content out of that history is the job of redact, found on the version endpoints. For the memory `mem` in `store`, the delete call is:

```python
client.beta.memory_stores.memories.delete(
    mem.id,
    memory_store_id=store.id,
)
```